**Q: Half of what I research is charts, PDFs and screenshots. Is a Claude Agent SDK research agent limited to text?**

It isn't. Enable the `Read` tool and Claude can analyze images, PDFs and other visual content. That supports multimodal research, meaning research across text and visuals: charts in market reports, diagrams in technical docs, and screenshot comparisons for competitive analysis. In the Python SDK, list it next to web search:

```python
from claude_agent_sdk import ClaudeAgentOptions

options = ClaudeAgentOptions(
    model="claude-opus-5-5",
    allowed_tools=["WebSearch", "Read"],
    max_buffer_size=10 * 1024 * 1024,
)
```

Watch the message buffer with images. The default `max_buffer_size` is 1MB (1,048,576 bytes), and base64 encoding enlarges images, which can cause buffer overflow errors. The code above raises the limit to 10MB.